**Q: I put `Read(/secrets/**)` as a deny rule in `~/.claude/settings.json` to protect every project's secrets folder. Claude Code still reads them. What did I get wrong?**

The anchor. In Claude Code user settings, a pattern with one leading slash resolves under `~/.claude`, so your rule blocks `~/.claude/secrets/**` and leaves the `secrets` directory in your project untouched.

A user-settings rule that should apply inside every project needs a `//` absolute path or a `~/` home-relative path. This version is anchored at the filesystem root:

```json
{
  "permissions": {
    "deny": ["Read(//**/secrets/**)"]
  }
}
```

Keep in mind that `Read` deny rules apply to Claude's built-in file tools. Some Bash commands, such as a script that opens files itself, can still read a denied file.